`created_at` sits beside `type`, `id` and `data` in the envelope (the outer JSON object) of a Claude Managed Agents webhook. It is not nested inside `data`. Its value is a timestamp string, and the moment it records is when the event occurred, not when Anthropic attempted the delivery. The attempt time is carried separately in the `webhook-timestamp` header. An envelope with `data` shortened:

```json
{
  "type": "event",
  "id": "whe_9d5c1f7e...",
  "created_at": "2026-03-18T14:05:22Z",
  "data": {
    "type": "session.status_idled"
  }
}
```